Browsing the repository of a wedding-planner app, Aisha finds a stray JSON file inside a subfolder. A colleague had changed into that folder before syncing the team's Claude agent for the first time, and now wonders whether the file belongs in `.gitignore`.

The file is `claude-lock.json`, the lockfile of `ant apply` (`ant` CLI 1.30.0 or later). The first `ant apply` writes it in whichever directory the command is run from, which is why the command should be run from the repository root:

```bash
ant apply agents/planner.md
```

The lockfile should be committed alongside the resource files, not ignored. It records the ID of the resource each file created, plus the organization and workspace where those resources live. Later runs, whether on Aisha's machine or in CI, use it to find the existing Claude API resources instead of creating them again.